Why couldn't a well-resourced competitor, starting today, replicate a startup's data flywheel in under two years? Anthropic's Founder's Playbook, in its chapter on the Scale stage, advises founders to answer that question on a single page with Claude's help. The page should also explain how the flywheel (the loop of usage, feedback and improvement) operates and how long it has been running. Its purpose is to inform product marketing, and the guide calls it a moat narrative.